**Paying for scripted calls to Claude**

A research software engineer at a nonprofit hydrology institute has written a script that sends sensor logs to Claude programmatically. He has been covering the charges himself and filing expense claims.

His group may already have a balance for this. Claude Max, Ultra, and Team plans include monthly credits for the Claude API. On the Claude Team plan for scientists, the discounted Team subscription for verified research groups, the amounts are $20 USD per Standard seat and $100 USD per Premium seat. Credits from all seats are pooled into one monthly balance, capped at $500.

With ten Standard seats and two Premium seats, his group's pool is $200 plus $200, or $400 a month. Adding two more Premium seats would bring the sum to $600, but the cap holds the balance at $500.